A person handing a long-running goal to an agent still has a part to play. At the outset they explain the outcome they are after and the reason it is important. If the objective or priorities shift, they say so. They look over the plan before anything else and later measure the results against the goal. Finally they report what worked, what should differ next time, and why. These are the four recommended practices for delegating to Claude Duet: sharing intent, keeping the goal current, checking the work and giving feedback.